A mock-interview trainer slips Claude a note each turn saying how many minutes remain, then removes the old note before the next request so stale numbers don't linger. That removal edits history the Claude API had already cached, and since prompt caching is a prefix match, everything after the deleted note is invalidated.

The cache-preserving version is a turn-scoped system message: a `"role": "system"` message in `messages` marked `clear_at: "next_user_message"`. The app leaves it in the transcript and never deletes it, so the earlier bytes stay identical.

This is a beta that needs the header `mid-conversation-system-clear-at-2026-08-21`. It works on the same models as mid-conversation system messages: Claude Opus 4.8, Opus 5, Opus 5.5, Opus 5.6, Fable 5, Fable 5.1, Fable 5.2, Mythos 5, Mythos 5.1, Mythos 5.2, Sonnet 5.5, Sonnet 5.6 and Haiku 5.5.